Teachers at a language school paste links to their upgraded claude.ai projects into a form, and a developer must turn each link into something his labeling script can use.

The link already holds the ID. For an upgraded project, which is the project in the new projects experience created when a classic project is upgraded, the ID is the text after `/project/` and before any question mark in its claude.ai URL. This Python function extracts it:

```python
def project_id_from_url(url):
    return url.split("/project/", 1)[1].split("?", 1)[0]
```

He can send the result to the project tag endpoints, a beta feature with the header `ce-project-tags-2026-10-09`. Reading the URL is useful here because no field connects a classic project's ID to the ID of its upgraded project.